**Skills and MCP compared: two tools in Anthropic's legal work**

Anthropic's December 8, 2025 article about its own legal team describes two mechanisms that the lawyers used with Claude. They do different jobs.

| | Skills | MCP (Model Context Protocol) |
|---|---|---|
| What it is | Files containing instructions, scripts and resources that Claude loads dynamically when relevant to a task | A way to pull information from other systems into Claude |
| What it supplies | Packaged expertise, such as a writing style or a memo format | Context from connected knowledge sources |
| Range described | Employment, commercial, privacy and corporate specialties, each served by different skills | Google Drive, JIRA tickets, Slack messages and Google Calendar |
| Guidance for lawyers | Use Skills for consistency and voice | Use MCP to connect knowledge sources |

Skills shape how Claude does the work. The article's examples are a skill that has Claude write the way an employment lawyer does and one that has it lay out memos as a product lawyer would.

MCP governs what information reaches Claude. As of the article's date, the legal team had used it to link Claude to the four systems in the table. The article says that drawing in all this information surfaces the right context at the right time. The advice to connect knowledge sources this way comes from the experience of Mark Pike, Anthropic's Associate General Counsel.

The team's privacy impact assessments (PIAs) show both at once. MCP servers connected Claude to a Google Drive folder of previous PIAs, while a Skill instructed Claude on format and concerns.